Getting additional per-simulation records out of an accepted clinical trial model, without changing that model, calls for a separate script. Claude writes it as `finalize.py`, which either imports the model or runs it again with an identical seed and an identical `n_sims` (simulation count). The accepted `simulate.py` and `params.json` stay frozen, and neither may be edited. This rule comes from `sim_finalize.md`, a prompt in the Clinical Trial Forecast skill of the anthropics/life-sciences GitHub repository.